# Why Anthropic rejects an MCP tunnel proxy's certificate

Each install of a Claude Enterprise MCP tunnel includes a proxy that presents a server certificate issued by a certificate authority (CA). When the proxy's log shows `tls handshake failed` request after request, that certificate is being rejected. The causes lie in the CA, the certificate, or the route name. For research preview tunnels, the fixes below require release 3.0.0 or later.

**The CA.** It has to be active on the tunnel. The test is a comparison: print the fingerprint of the install's CA and look for it under **Certificates** on the tunnel's page in claude.ai. Two histories lead to an inactive CA. An organization may have supplied its own CA without ever adding it, in which case an Owner (Owner or Primary Owner) adds it to the tunnel. The CA may instead have expired or been revoked, and then the tunnel's CA is replaced.

**The server certificate.** It can expire, including when a renewal didn't happen. A certificate that you supply yourself can also fall short of one of the requirements. Check it, then renew it with a certificate that passes.

**The route name.** A route maps a name to an MCP server's internal URL, and the name becomes the subdomain of the connector URL. An underscore in the name falls outside what a wildcard certificate covers, so `docs_mcp` fails where `docs-mcp` works. Renaming with hyphens produces a different connector URL, which adds two steps: apply the configuration change, and add the connector with the new URL.